Every iPhone at Hannah's insurance brokerage is company-owned and enrolled in Microsoft Intune, so she restricted her app-protection policy to Intune-managed devices. One broker downloaded Claude for Intune, the managed version of Claude for iOS for Enterprise plans, from the App Store and was thrown back to the sign-in screen moments after signing in.

The restriction is the likely cause. When Claude for Intune is installed from the App Store, that copy can count as unmanaged even though the phone is enrolled. A policy limited to managed devices skips it, and with no policy in force the app signs the employee out. Hannah needs the policy to cover unmanaged devices as well. She removes the limit wherever she set it, in the device-type setting or in an assignment filter. This holds even for an organization like hers, where all phones belong to the company.